"Summarize this agreement" is the entire prompt behind a film production company's prototype. For one location agreement, the result dwells on the property's description. For the next, it covers fees and skips the shooting hours that the line producer actually needed. The developer keeps rerunning requests in the hope of a better draw.

The cause is that no single correct summary exists for any given document. Without clear direction, it can be difficult for Claude to determine which details to include. The remedy comes before any more code: identify the specific information that the summary must contain.

The developer sits down with the producer and the company's lawyer and writes out the list, for instance owner and signatory, shooting dates and hours, fees, restoration duties and cancellation terms. That list then becomes the direction Claude receives for each location agreement it summarizes.